Approximately 3,000 remote consultations a day in peak winter periods, and a base of 2.5 million patients spread across Germany and Switzerland, describe the scale of Medgate's service. Those patients are linked to doctors by phone, by mobile app and through healthcare system integrations. Anthropic, which profiled the company as a Claude Code customer, ranks Medgate among the largest telemedicine providers in Europe.